**Reviewing instructions before Claude saves them**

To catch confusing or unnecessary text in instructions that Claude drafts for a recurring job, have Claude display the markdown before anything is saved. Cut what doesn't belong, and only afterwards ask for the result to be saved under a memorable name. When Claude is unable to do the saving itself, request a step-by-step guide instead. This is how AI Fluency for Scientists (beta), a Claude Academy course, takes an already scoped skill (written instructions Claude opens for matching jobs) from draft to saved form.